Submitting the form at claude.com/form/mcp-tunnels is how a developer asks to use tunnels for MCP servers on Claude Platform. The request is needed because the feature, MCP tunnels, is offered there as a research preview. Someone working in Claude Enterprise rather than Claude Platform should look for the separate material on MCP tunnels in Claude Enterprise instead of following the Claude Platform Helm steps.